A veterinary records startup created an encryption key in Google Cloud KMS, granted Anthropic's service account both required roles, and pasted the key's name into the Claude Console. Verification still fails, and the engineer has checked the IAM bindings twice.

One cause to rule out is the key's label. Customer-managed encryption keys (CMEK) let an organization protect its Claude data with a key from its own cloud account. With Google Cloud KMS, verification fails unless the key has this label:

```text
anthropic-org-<ORGANIZATION_UUID>=true
```

The label key is `anthropic-org-` followed by the Anthropic organization ID, and the value is `true`. The ID is the UUID without the `org_` prefix, written in lowercase. Copy it from the Organization page in the Claude Console, or from **Organization and access** under **Organization settings** in claude.ai. After adding the label, click **Verify** again.